At 2 a.m. each night, a container at a public library wakes up, asks Claude to write blurbs for newly shelved books, and shuts down. The developer who built it signed in through a browser on his desktop and now wonders whether to repeat that step for the container.

He should not. The interactive `ant auth login` flow of the `ant` CLI (Anthropic's command-line tool for the Claude API) is meant for development on your own machine. A container running unattended is a non-interactive workload, in the same class as CI jobs and servers. Workloads of that kind authenticate to the Claude API with Workload Identity Federation, which `ant` reads from federation environment variables. He keeps `ant auth login` for his desktop and sets up federation for the nightly job. `ANTHROPIC_API_KEY`, `ANTHROPIC_AUTH_TOKEN` and a named profile are all checked before federation variables.